Walking through a long day of Claude Code usage data works as a loop: request, inspect, repeat. After the first call to the Claude Code Analytics API, an Admin API endpoint, look at the flag that signals more results. A true value means the response also holds a cursor token to send back, and a false value ends the loop. That flag is `has_more`, the token arrives in `next_page`, and it returns to the server as the `page` parameter. An example response whose records all fit on one page ends with these two fields:

```json
"has_more": false,
"next_page": null
```